Tool use can serve as a way to get JSON output from Claude. A reference answer in the evaluation set of the July 2024 Claude Cookbook guide "Retrieval augmented generation" names three things that the approach relies on. The request provides a single tool. It sets `tool_choice` explicitly. The tool's name and description are written from the model's perspective.